Someone holding an AWS access key ID, a secret access key and a session token can use them to update a vault credential on Claude Platform on AWS. In the sample curl call for the beta Update a Credential endpoint (`anthropic-beta: managed-agents-2026-04-01`), the key pair goes in `--user "$AWS_ACCESS_KEY_ID:$AWS_SECRET_ACCESS_KEY"` and the token in the header `x-amz-security-token: $AWS_SESSION_TOKEN`. The flag `--aws-sigv4 "aws:amz:$AWS_REGION:aws-external-anthropic"` makes curl sign the request. This scheme, used in place of `Authorization: Bearer $ANTHROPIC_API_KEY`, is AWS SigV4 signing.